**Q: First project on the Claude API. I had to change a setting that I know resets the prompt cache. How do I tell whether caching is still healthy afterward?**

Look at your cache reads and confirm that they have not dropped. That is the check to run after any cache-invalidating change, such as a new `effort` value, a different thinking configuration or an edited tool definition.

If reads have fallen, use cache diagnostics, the Claude API feature that shows where the prefix diverged. The location matters because the cache matches the request byte for byte in the order tools, system prompt, messages, and everything after the point of divergence is billed as a cache write instead of a read.